A fintech team wants its runbook MCP server usable from claude.ai through an MCP tunnel in Claude Enterprise. One engineer proposes rewriting the sign-in discovery files so that Claude finds the private identity provider. The team's developers, however, also sign in to that server from Claude Code on their laptops.

The proposal is the method called split metadata. After the authorization server has a tunnel route, you edit its metadata document and the MCP server's. From then on, every client that reads those two documents receives tunnel hostnames, which accept connections only from Claude. Clients on the company's own network, Claude Code on a member's computer included, lose the ability to sign in.

This team should therefore use the **Tunnel OAuth configuration** instead. That connector setting stores the URLs and leaves both documents as they are.